Driving any application a human can drive sounds like a reason to use one tool for everything, but that reach comes from a loop of viewing a screenshot, sending mouse and keyboard actions, and then typically waiting for another screenshot after each batch. The loop makes this the slowest of the common tool choices on Claude Platform, even though it can stand in for most of the others. It describes the computer use tool, and more specific tools come first whenever they can handle the job.